**Q: For my Zoom App's Domain Allow List, I paste the full ngrok link with `https://` like the other fields, correct?**

No, this field takes the host without a protocol. The Debugging Guide in the Zoom plugin's `zoom-apps-sdk` skill, from Anthropic's knowledge-work-plugins repository, places the Domain Allow List in your app's Feature tab in Zoom Marketplace. For local development through ngrok, the HTTPS tunnel to your local server, it lists these entries:

- `xxxxx.ngrok.io`
- `appssdk.zoom.us`, if the app uses the CDN

The second entry is conditional on CDN use. The full `https://xxxxx.ngrok.io` form belongs in other fields, such as the Home URL and the OAuth Allow List.